**`limit_usd`, `previous_limit_usd` and `limit_action` on a spend limit update**

In a `platform_spend_limit_updated` activity from Anthropic's Compliance API (`GET /v1/compliance/activities`), `limit_usd` is the org-level spend limit's threshold after the change and `previous_limit_usd` is the threshold before it. Both are in USD cents. `limit_action` is the action taken when the limit is reached, either `notify_only` or `notify_and_pause`. All three are set only when the amount changed. A raise from $200 to $500 looks like this excerpt:

```json
{
  "type": "platform_spend_limit_updated",
  "previous_limit_usd": 20000,
  "limit_usd": 50000,
  "limit_action": "notify_only"
}
```